During a cleanup of a dog-grooming scheduler, a new maintainer finds three similar-looking "set global" lines in the startup file and suspects that two of them are redundant.

Each one does different work in the OpenTelemetry setup for the Anthropic TypeScript SDK, where a span is the timed record of one operation:

```typescript
trace.setGlobalTracerProvider(provider);
context.setGlobalContextManager(new AsyncLocalStorageContextManager());
propagation.setGlobalPropagator(
  new CompositePropagator({
    propagators: [new W3CTraceContextPropagator(), new W3CBaggagePropagator()],
  }),
);
```

`trace.setGlobalTracerProvider` registers the tracer provider, and it must run before the first call that should be traced. `context.setGlobalContextManager` installs the context manager, which lets the SDK's spans nest under the scheduler's own spans. `propagation.setGlobalPropagator` supplies the propagator that the SDK uses to send the `traceparent` and `baggage` headers; `TracerProvider` does not register one. The three namespaces `trace`, `context` and `propagation` are imports from `@opentelemetry/api`.